**I'm writing a parser for the response from the Admin API's tunnel reveal_token call. What comes back?**

The Reveal Tunnel Token endpoint, `POST /v1/organizations/tunnels/{tunnel_id}/reveal_token`, returns a `BetaOrganizationTunnelToken` object with three fields. `type` is always `tunnel_token`. `id` is a string that identifies the current token value. `tunnel_token` is a string holding the MCP tunnel's connection token itself, so that name appears both as a field and as the value of `type`.

A 200 response looks like this:

```json
{
  "id": "ttkn_bb97000eaec162831399ca9b6684a4fdf5be49ace5683057b017aab5c87e19e0",
  "tunnel_token": "eyJhIjoiRVhBTVBMRSIsInQiOiJFWEFNUExFIiwicyI6IkVYQU1QTEUifQ==",
  "type": "tunnel_token"
}
```

This Claude Admin API endpoint is deprecated and will be removed after a migration window; new integrations belong on `/v1/tunnels` on the Claude API.